**Did a mod's drawing keep the result of `next(e)`?**

A Claude Code mod's `ui.render` hook can include what `next(e)` returned in its drawing or omit it. How a test tells which happened depends on whether it stubs `ui.render`, meaning it answers that event in Claude Code's place. With such a stub, search for the stub's elements using `find`. Without one, call `keepsBeneath()` on the `$.ui.mount` handle: `true` means included, `false` means omitted. That method needs Claude Code v2.1.321 or later.

```typescript
// No ui.render stub; ui is the $.ui.mount handle
const kept = await ui.keepsBeneath()
expect(kept).toBe(false)
```